The cold-start-interview skill in the employment-legal plugin (Anthropic's claude-for-legal repository) varies its escalation questions by practice setting. Midsize firm, large firm and in-house users are asked about their reporting line, who approves terminations above the severance threshold, and who signs off on RIFs (reductions in force). Government, legal aid and clinic users follow the supervision model instead: who reviews work product, what the sign-off chain looks like for client communications, and whether a supervising attorney of record is assigned per matter.